A car-rental chat learns, several turns in, that the driver has just bought the roadside package. To pass this on, the backend inserts a line that begins with "[ADMIN NOTE]" and labels it as if the driver had typed it.

The Claude Messages API has a proper place for such a line: a mid-conversation system message, which is an entry with `role: "system"` inside the `messages` array. As a Python list for the Anthropic Python SDK:

```python
messages = [
    {"role": "user", "content": "I have a flat tire."},
    {"role": "assistant", "content": "Are you parked somewhere safe?"},
    {"role": "user", "content": "Yes, at a rest stop."},
    {"role": "system", "content": "This driver now has the roadside package."},
]
```

No beta header is needed. The feature works only on supporting models, so the developer confirms that the chosen model is one of them. The first message in the array must still be `user`.